# Deciding on the web search and GitHub connectors in Claude Desktop on 3P

Claude Desktop on 3P bundles connectors that an administrator enables in the `managedMcpServers` key. Such an entry sets `server` in place of a transport, and each built-in server has fields of its own. Two of them are `websearch` and `github`.

## Do users need web search added?

- **Inference runs on the Anthropic API or Vertex:** skip the entry. The model's built-in web search is already available.
- **The inference provider has no built-in search:** add an entry with `server` set to `websearch`, which appears as **Web search** in the in-app configuration window. Searches then run from the user's device.

A `websearch` entry is incomplete without `provider`. Pick `brave`, `tavily` or `exa` for those services, or `custom` for an endpoint you name yourself. No other value is accepted.

## How should people sign in to GitHub?

Setting `server` to `github` turns on the connector shown as **GitHub** in the configuration window. The choice turns on the optional `clientId` field.

- **You have a GitHub OAuth app:** put its client ID in `clientId`, and make sure device flow is enabled on that app.
- **You leave `clientId` blank:** people connect with their GitHub CLI sign-in, after first running `gh auth login`. Claude gets all of that sign-in's access, within `toolsets`, `readOnly` and `toolPolicy`. Older app versions drop an entry without `clientId`, so update them first.

This entry uses the OAuth app route:

```json
{
  "name": "github",
  "server": "github",
  "clientId": "your-oauth-app-client-id"
}
```